**Q: Say my agent is running on NVIDIA OpenShell and tries something none of my rules mention. Does it go through? And would I find out afterwards?**

It does not go through. According to Anthropic's Claude changelog entry of Sep 28, 2026, NVIDIA OpenShell blocks anything that a rule doesn't allow, so an action with no rule permitting it is stopped. As for finding out, OpenShell logs every decision it makes. The rules in question govern the tools, files, network connections, and data that an agent can reach. This applies when OpenShell serves as the runtime for a self-hosted sandbox in Claude Managed Agents, an option announced in public beta that lets a team review what an agent did.